**Where to look in the merchant agent's code: a decision guide**

Anthropic's anthropics/commerce-agents repository spreads its merchant agent, a Claude-based back-office agent, over a shared core and three sibling directories. The right file depends on the question being asked.

**If the question concerns one path only,** leave the core. Turn loops are in `runtime-messages-api/` and `runtime-agent-sdk/`, and the hosted path's server is in `managed-agents/`. Anything that all three paths agree on is in `merchant-agent/core`, the Python package `merchant_agent`, where the remaining answers are found.

**If it concerns guardrail checks on a change,** open `changes.py`. Its `check_guardrails` runs at staging and again at apply. The in-memory `ChangeLedger` is in the same file.

**If it concerns the `run_analysis` tool,** open `analysis.py`, which defines that tool's contract. The delegate's prompt and tools are there, together with `check_analysis_sql`, `cap_analysis_table` and the metrics payload derived from an `AnalysisResult`.

**If it concerns grounding,** open `grounding.py` for the metrics and queue grounding rules and the `change_requested` detector, which are for the earlier models.

**If it concerns the `merchant_data` fence or the extraction prompt,** the files are `fencing.py` and `memory.py`. The function `build_memory` is elsewhere, in `executor.py`.

**If it concerns how a tool is handled,** open `executor.py`. `MerchantToolExecutor` provides one handler per tool over the shared frame, and it is subclassed and passed on as `executor_class`.

**If it concerns testing the core,** run:

```bash
pytest merchant-agent/core/tests
```